**If Pinecone is storing vectors, where does the readable product text go in the Claude Cookbook RAG example?**

It travels with each vector as metadata. The February 2024 Python notebook on retrieval-augmented generation (RAG) builds three parallel lists per batch: unique IDs, the `voyage-2` embeddings, and metadata dictionaries holding the original description. It zips them together and upserts (uploads) the result to the index.

```python
embeds = [record for record in res.embeddings]
ids_batch = [f"description_{idx}" for idx in range(i, i_end)]
metadata_batch = [{"description": description} for description in descriptions_batch]

to_upsert = list(zip(ids_batch, embeds, metadata_batch, strict=False))
index.upsert(vectors=to_upsert)
```

`res` is the result of Voyage's `vo.embed` call on `descriptions_batch`, `i` and `i_end` are the batch's start and end positions, and `index` is the connected Pinecone index. Each record's text sits under the `description` key.